Clients who already know a company need the new information from a quarter rather than an extensive retelling of its background. A report for them concentrates on beat/miss (how results compared with estimates), key metrics, revised estimates and thesis impact, and it goes out 1-2 days after the numbers appear, within 24-48 hours of the release. That is how an earnings update is defined by earnings-analysis, a skill in Anthropic's GitHub repository anthropics/financial-services.